**Q: `/fork` gave me a subagent, not a new background session. Why?**

Agent view is probably turned off for you. In Claude Code, the behavior of `/fork` depends on that feature. With agent view on, the command copies your current conversation into a new background session, which appears as its own row on the `claude agents` screen while the original keeps running. With agent view turned off, `/fork` starts a forked subagent instead of copying the session.

Agent view is the research-preview screen for dispatching and managing background sessions. If you want the separate background copy, agent view has to be on when you run `/fork`.